An off-by-one slice in a car-repair diagnostic chat leaves one old message behind whenever the history is condensed. On some code paths the next call fails at once; on others it succeeds and the stale message travels along unnoticed.

The chat uses on-demand compaction (Claude API beta, header `compact-2026-09-04`), in which a signed `compaction` block replaces the messages it summarizes. The position of the leftover explains both outcomes. A summarized message that precedes the block triggers a 400 error with the code `compaction_block_misplaced`. A summarized message that follows the block may raise nothing, and the API delivers it to Claude a second time alongside the summary.

The quiet case costs more on models with preserved thinking: thinking inside those leftover messages, and thinking in the messages after them, becomes invalid. The fix is to delete precisely the messages that the compaction request carried, leaving the block first in `messages`.